**Beyond orders, stock and finance, which Bling records can Claude work with? I'm mostly thinking about customers, proposals and buying from vendors.**

Bling MCP, the Model Context Protocol connector between a Bling ERP account and Claude, lists tools in the Claude marketplace for contacts, proposals, purchasing and company data. Contacts have `createContact` and `getContact`. Proposals have `createProposal` and `getProposal`. Purchasing is covered by `createPurchaseOrder` and `getPurchaseOrder`. Those three areas each show a pair of tools, one named "create" and one named "get." For company data, the listed tools include `getCompanyBasicData`.